Writing an internal handbook, Ravi, a technical writer at a yoga-streaming company, needs to explain who looks after what once a class has been recorded, since some of it seems to live at Zoom and some in AWS.

The company records with Zoom Video SDK and Bring Your Own Storage (BYOS), which saves cloud recordings directly to its Amazon S3 bucket. The Zoom plugin for Claude flags that these recordings have two components. The metadata is held at Zoom and managed through Zoom APIs or the web portal. The recording files are held in the customer's S3 bucket and managed by the customer or AWS.

To manage, play and download BYOS recordings, the handbook can point to the Video SDK Cloud Recording APIs at https://developers.zoom.us/docs/api/video-sdk/#tag/cloud-recording.